When an attached upload seems to be missing in a Claude Managed Agents (beta) session, the path in the prompt is worth checking. A request such as "count the rows in `/data.csv`" names a location that does not hold the file, while "count the rows in `/mnt/session/uploads/data.csv`" names the real one. The mismatch comes from how the file resource's `mount_path` is interpreted: a setting of `mount_path: "/data.csv"` is placed under the `/mnt/session/uploads/` directory instead of at the root of the filesystem.